The `name` field on a Claude Platform user profile, the record for one end customer, is optional. When you send it, use the customer's real-world name, which for a company means its legal name if you know it. If the name is one you can't share, omit `name` and send `external_user_details.name_hash` in its place. Email addresses have no field of their own on a user profile, so they are represented by `external_user_details.email_hash`.